**Q: What does the nda-review skill in Anthropic's claude-for-legal repository do, and who is it meant for?**

It triages inbound non-disclosure agreements (NDAs). The nda-review skill belongs to the commercial-legal plugin, also called the Commercial Counsel plugin, in the claude-for-legal GitHub repository. It is a reference skill that has Claude quickly sort each incoming NDA into one of three buckets, GREEN, YELLOW or RED, so that a team spends lawyer time only on the agreements that need it. The intended users are sales and business development staff, who can run the triage themselves before contacting legal. As with everything the plugin produces, its README describes the output as a draft for attorney review and not a legal conclusion.